**Q: What do people actually use Claude Code hooks for?**

Hooks, the user-defined shell commands that Claude Code runs at set points in its lifecycle, serve three broad purposes: enforcing project rules, automating repetitive tasks, and connecting Claude Code to the tools you already have.

Common concrete uses include these:

- Formatting a file after Claude edits it.
- Validating a command, or blocking it before it executes.
- Sending you a notification when Claude needs input.
- Injecting context at the start of a session.

A team that wants consistent code style might run its formatter from a hook, while someone who steps away during long tasks might begin with a notification hook.